Running `/status` in Claude Code shows which model you are on but says nothing about backup models, and no confirmation of them appears at launch either. Their absence from those places does not mean the configuration was missed. You first see evidence of it when a switch actually happens and an interactive session shows a notice. This is the normal behavior of a fallback model chain.